For a year, an online language school has produced practice stories through discounted asynchronous runs from a Go backend. Now the team wants a Claude capability that is still in beta for one of those runs, and the developer can't see where to switch it on in the call he has always used.

That call, on `client.Messages.Batches`, is the non-beta path to the Message Batches API. In the Claude Go SDK, a batch that needs a beta feature goes through a different service, `client.Beta.Messages.Batches`. Changing the service also changes the types, since each batch type has a `Beta` twin. `MessageBatchNewParams` becomes `BetaMessageBatchNewParams`, which carries the `Betas` field, and `MessageBatchGetParams` becomes `BetaMessageBatchGetParams`. The developer swaps both the service and the types for the beta run. Runs with no beta feature can stay on `client.Messages.Batches`.